Creating the bucket and connecting it are separate jobs when rolling out the beta Enterprise Frontier Safeguards on Claude Models on Google Cloud (Anthropic managed). Making the Google Cloud Storage bucket and key and granting Anthropic access falls to a cloud admin, who does it with a setup file obtained from the Claude Console. Connecting that bucket, enabling the feature per workspace and attaching any key is the Organization Admin's task in the Claude Console. Reviewing Safety Cases afterward belongs to the organization's own reviewers.